To forecast spend, the founder of a microbiology study-guide app subtracts every declined Claude API call from the estimate, reasoning that an undelivered chapter costs nothing. The forecast comes in low.

A refusal, a response in which a safety classifier declined the request and `stop_reason` is `refusal`, can arrive at two moments: before any output or partway through it. A refusal partway through a response is billed, even though the app should discard the partial text. An early refusal isn't always free either, since refusals in some categories are also billed when they come before any output. The category is the policy area that the response names in `stop_details`, for example `cyber`, and it can be `null`. For a sound forecast, count mid-response refusals as paid, and record the category of early refusals so the billed ones can be identified.